**`BetaToolResultBlockParamContent` and its Go and Java counterparts**

`BetaToolResultBlockParamContent` is the result type of a C# tool in the beta tool runner, the Claude SDK helper that executes tools automatically, and it can be delivered through `Task.FromResult`. Go uses `anthropic.BetaToolResultBlockParamContentUnion`, returned alongside an `error`. Java uses `BetaToolResultBlockParam.Content`.

```csharp
return Task.FromResult<BetaToolResultBlockParamContent>($"{a + b}");
```

```go
return anthropic.BetaToolResultBlockParamContentUnion{
	OfText: &anthropic.BetaTextBlockParam{Text: "20°C, Sunny"},
}, nil
```

```java
input -> BetaToolResultBlockParam.Content.ofString("20°C, Sunny")
```